**Q: So I've got an MCP server working for myself, and now my teammates want in. Does Claude Academy cover getting it out to others, logins and slow tools included?**

Yes, in the course "Build an MCP server", under the part titled "Serve it to other people". That part is the last set of lessons before the course quiz, and it has four of them:

- Give your MCP server a URL
- Choose a sign-in option for your MCP server
- Pass data from one MCP tool to another
- Keep long-running MCP tools from timing out

For logins, go to the sign-in lesson. For slow tools, go to the lesson on timeouts, which closes the part.